**Can I offer a beta track and a stable track of one Claude Code plugin?**

Yes, with two marketplaces. Host two `marketplace.json` catalogs whose plugin entries point at different refs (branches or tags) of the same plugin, and let each person add whichever track they prefer. Make sure the two catalogs have different top-level `name` values, such as `stable-tools` and `latest-tools`. Claude Code tells marketplaces apart by `name`, and one user can't have two marketplaces registered under the same name simultaneously. Also give the refs different versions in `plugin.json`, or omit `version`, so that updates get detected.